**Q: Our Windows users have OpenSSH installed under their local app data folder, so the full path is different for each person. Can the SSH path setting in Claude Desktop handle that?**

It can, under certain conditions. In Claude Desktop on 3P, `sshClientPath` gives the path to the `ssh` program used for SSH sessions in Code. On Windows, that path may start with `%LOCALAPPDATA%\` when `sshTransport`, the key that selects the SSH engine, is set to `system-openssh`.

Device management must set such a path as a plain string, and organizations that use the Admin Console cannot use one at all. Check the folder's permissions before you choose it: the path should be one users cannot write to, because anyone who can replace the program can see SSH passwords and get around `sshClientPath` and `sshHostAllowlist`.